**Decision Guide: Matching a Report Type to a Local Falcon Tool**

Local Falcon is a Claude marketplace plugin whose listing says that it brings Claude real-time local search data from Google Maps, Apple Maps, and AI search platforms. Many of its tools are named for a type of report. The entries below match five of those types to the tools that the listing names for them.

**If the subject is a scan:** the tools are `listLocalFalconScanReports` and `getLocalFalconReport`. This group also has a tool named for running a scan, `runLocalFalconScan`.

**If the subject is a trend:** the pair is `listLocalFalconTrendReports` and `getLocalFalconTrendReport`.

**If the subject is a location:** look to `listLocalFalconLocationReports` and `getLocalFalconLocationReport`.

**If the subject is a keyword:** Local Falcon provides `listLocalFalconKeywordReports` and `getLocalFalconKeywordReport`.

**If the subject is a competitor:** the two tools are `getLocalFalconCompetitorReports` and `getLocalFalconCompetitorReport`.

The trend, location and keyword tools follow one pattern. A name that begins with "list" and ends in the plural "Reports" is paired with a name that begins with "get" and ends in the singular "Report", and the report type sits in the middle of both.

Two groups depart from that pattern. The competitor tools both begin with "get", so the final "s" is the only difference between them. In the scan group, the singular tool is `getLocalFalconReport`, which has no report type in its name.